Leon, a data journalist, was reconstructing a busy afternoon on a blockchain. He knew the time of day, needed the matching block, wanted the events a certain contract emitted around then, and also wanted to quote current network fees.

The Etherscan connector for Claude has a tool for each part. `get_block_by_timestamp` resolves a block, a batch of recorded transactions, from a timestamp. `get_logs` queries event logs by address and topics over a block range. `get_gas_oracle` reads live gas-oracle prices, gas being the fee for using the network. `get_supported_chains` lists all supported chains. Leon can have Claude confirm his chain is on that list, turn his start and end times into blocks, and then query the contract's logs between them. The gas figures are live prices, so they suit his note about current fees.